"Flag internal inconsistency" is a guardrail in the `/regulatory-legal:customize` skill of Anthropic's claude-for-legal repository. If a requested change would make the regulatory profile inconsistent, Claude is to flag the tension. The skill gives two examples. One is a regulator in scope when the user's jurisdiction footprint contains no jurisdiction that the regulator covers. The other is a weekly digest combined with a materiality threshold that yields fewer than one item a quarter.